**There's an old comment in our repo, dated late 2024: "can't seed the assistant's reply here because this request has tools." Did the Claude API ever change that?**

Yes. Seeding the reply is called prefilling: you supply the opening of Claude's response yourself, and Claude continues from it. On January 15, 2025, the Claude API began allowing developers to prefill Claude's response when using tools, so your comment was written before that change shipped. The January 15, 2025 announcement named no particular models. Before you delete the comment and add a prefill, run a test request that combines tools and a prefilled response against the Claude model your project calls now.